Marco runs operations for two businesses. He created a new Claude Team plan for his bakery chain, and staff found it on their own when they signed up with work emails. His wholesale company has had a Claude organization for a while, yet nobody there is offered a way to join at sign-up.

The difference comes from the defaults for organization discovery, the Claude feature that lets people with a work email find and join their company's organization:

- New Team plan organizations: on by default, pre-selected during plan onboarding.
- New Enterprise plan organizations: off by default, shown disabled on the Organization and access page.
- Existing organizations: off by default.

For the wholesale company, an admin can switch discoverability on at any time from Organization settings > Organization and access, provided the organization doesn't have single sign-on (SSO) enabled.